**Got a `compaction` block with `content: null` from the Claude API. My code deletes old messages once compaction returns. Bug on my side?**

The null is expected, but the deletion is a bug in this case. Compaction makes a call that writes a summary of the conversation, and safeguards apply to that call as well. When they decline it, `stop_reason` is `refusal` and no summary exists. With threshold compaction, that shows up as exactly what you saw: a `compaction` block whose `content` is `null`.

No fallback runs for a declined summary, so another model won't supply it. Check `stop_reason` before removing anything, and hold on to the original messages when it's `refusal`.